**Auto-reload is just there so my Claude API credits never run out, right? So I should set it as high as possible?**

Continuous service is only half of its job. For Claude API organizations with standard rate limits, auto-reload is turned on and configured on the Billing page of the Claude Console, at platform.claude.com/spending/billing. You choose a threshold, and at that threshold your account automatically charges the card on file to replenish usage credits.

The limits you pick deserve careful thought. Besides keeping the service running, auto-reload limits act as a safeguard against unexpectedly high usage, the kind that can result from a leaked API key or a mistake in your code. Weigh both roles before settling on the numbers.